A climbing gym's volunteer coder received the middle of a C# program from a friend. It sends route write-ups to Claude as one bulk job, but the top of the file was cut off, so the imports and the line that defines `client` are gone.

The program uses the Message Batches API through the Anthropic C# SDK, and its opening lines are these:

```csharp
using System;
using System.Linq;
using System.Threading.Tasks;
using Anthropic;
using Anthropic.Models.Messages;
using Anthropic.Models.Messages.Batches;

AnthropicClient client = new();
```

Three namespaces come from the SDK: `Anthropic`, `Anthropic.Models.Messages` and `Anthropic.Models.Messages.Batches`. The three `System` ones support the surrounding code: `Console.WriteLine` for output, `Select` and `OfType` for pulling text out of results, and `Task.Delay` for the pause between status checks. With `client` created, the batch methods `Create`, `Retrieve` and `ResultsStreaming` are called on `client.Messages.Batches`.